**Q: So at the end of the initiating-coverage workflow I should get both the Word report and the Excel model, right? What are they called?**

Right, Task 5 (Report Assembly) of the initiating-coverage skill in Anthropic's anthropics/financial-services repository specifies two files, to be packaged together for final delivery. The primary deliverable is the initiation report, and the supporting deliverable is the financial model from Task 2:

```
[Company]_Initiation_Report_[Date].docx
[Company]_Financial_Model_[Date].xlsx
```

The sample filename given for the report is `Tesla_Initiation_Report_2024-10-27.docx`, which fills in the company name and the date.